Live activity from one delegated agent, such as a researcher that a coordinator sent off to read sources, is available on that agent's own stream in Claude Managed Agents (beta). Your read loop ends when the thread reports `session.thread_status_idle`, and it should then inspect the event's `stop_reason`, which has the same shape as the session-level idle's: `budget_reached`, for example, means the thread paused at the session's shared budget. The stream is opened over HTTP with `GET /v1/sessions/{sid}/threads/{tid}/stream`, or in the Python SDK with `client.beta.sessions.threads.events.stream(thread_id, session_id=...)`.